**Worked example: would this answer pass the Claude Cookbook RAG judge?**

In the Claude Cookbook guide "Retrieval augmented generation" (July 2, 2024), a judge model checks each Generated Answer from the RAG pipeline against a reference Correct Answer. Claude 3.5 Sonnet filled that role in the recorded run, grading answers written by Claude 3 Haiku. Its standard can be applied as three checks: whether the key points are present, whether anything critical is missing, and whether anything contradicts the reference. Different phrasing and additional compatible detail do not cost the answer its pass.

**Case A: same content, different words.** The Correct Answer, based on the Claude documentation of that time, gave Claude for Sheets two advantages over chained prompts. It could test prompts in parallel across evaluation suites, which is more efficient than sequential chained prompts, and it was better suited to office tasks such as survey analysis and data processing. The Generated Answer stated both advantages with slightly different wording and structure. Nothing critical was missing and nothing conflicted, so the verdict was correct.

**Case B: same content, plus an addition.** The Correct Answer, again from that period's documentation, explained how to create multiple test cases for a prompt: click 'Add Test Case', enter values for the variables in the prompt, and repeat the process for each additional case. The Generated Answer listed those steps and also mentioned that the evaluation suite can be re-run. Claude 3.5 Sonnet noted the extra detail, found that it did not contradict the core information, and ruled the answer correct.